**Two Bedrock code paths, one list of Claude betas**

*An older service of ours calls InvokeModel and a new one calls a `bedrock-mantle` endpoint. Both are Amazon Bedrock, so I assumed they could share the beta-sending code.*

They can share the names but not the transport. Claude in Amazon Bedrock (`bedrock-mantle` endpoints) takes betas the way the Claude API does, in a header, comma-separated when there are several:

```
anthropic-beta: thinking-binding-controls-2026-08-01,compact-2026-09-04
```

InvokeModel does not read betas from a header. It takes them from the request body, one name per array element:

```json
{"anthropic_beta": ["thinking-binding-controls-2026-08-01", "compact-2026-09-04"]}
```

These snippets show only the format. Not every platform accepts every beta, so check that each one you list is accepted where you send it.